**Making a person approve a toolset's calls on Amazon Bedrock**

A developer who wants a human to approve every call from a toolset has two levels to cover in the Claude Managed Agents beta on Amazon Bedrock. One is the toolset-wide default, and the other is any per-tool entry that carries a different policy of its own. When the agent is new, its creation request should cover both levels. The toolset-wide field is `default_config.permission_policy`, the per-tool entries live in `configs`, and the policy to set at both levels is `always_ask`. The toolset-wide fragment looks like this:

```json
{"default_config": {"permission_policy": {"type": "always_ask"}}}
```